Three event planners have to agree on a venue budget by Friday, and the one chairing the meeting suspects it could turn tense. She wants to know in advance where the three of them will see things the same way and where they might collide.

The Cloverleaf plugin for Claude can show relationship dynamics for a group of this size. It covers two to four people and a specific situation, and it presents the result as an interactive card. The card shows where the people align, where they may clash, and what each person needs. Since her group has three members, it fits the range. With a Cloverleaf account that has completed assessments connected to Claude, she can ask about the three of them and the budget meeting, then read the card before Friday.